# `/status` as the first step for a 401 Invalid authentication credentials error

`/status` is the Claude Code command that shows which credential is active, and it's the place to start for `API Error: 401 Invalid authentication credentials`. The rejected credential can be the saved login or an approved `ANTHROPIC_API_KEY`, and each has its own fix. The error text begins `Please run /login`, yet `/login` doesn't replace an active API key, so identify the credential before choosing a remedy.